A developer at a telecom reseller is building a tool that has to look after phone service across many client accounts, and she wants to know which Zoom permission matches that job. The answer is in the partner-built Zoom plugin in Anthropic's knowledge-work-plugins GitHub repository. Its file `skills/oauth/references/classic-scopes.md` lists Zoom's classic OAuth scopes, the named permissions an app requests, each with its associated APIs. The file cites developers.zoom.us/docs/integrations/oauth-scopes/ as the origin of its contents.

Under the Phone heading she finds `phone:master`, described as "View and manage all sub accounts' Zoom Phone information". That wording differs from `phone:read` ("View your phone information") and `phone:read:admin` ("View all users' phone information"), since only `phone:master` of these three mentions sub accounts and management. The API names listed beneath it let her check each call her tool needs.